**Q: Font weights and size ratios for a Claude frontend prompt. Concrete numbers?**

Use extremes. The typography-only prompt in the Claude Cookbook guide "Prompting for frontend aesthetics" (October 21, 2025), which is font guidance appended to the system prompt, gives these numbers:

```text
**Use extremes:** 100/200 weight vs 800/900, not 400 vs 600. Size jumps of 3x+, not 1.5x.
```

For weight, it contrasts very light text at 100 or 200 with very heavy text at 800 or 900, and it rejects the mild step from 400 to 600. For size, it asks for jumps of 3x or more and rejects 1.5x. A heading over 16px body text would be 48px or larger under that rule, where a 1.5x jump gives 24px. The guide's Python notebook sends this prompt to `claude-sonnet-5-5`.